**Q: In the Claude API Java SDK I tried to catch `AuthenticationException` for a 401. Isn't that the name?**

Java calls the 401 class `UnauthorizedException`; `AuthenticationException` is the PHP SDK's name. The Java exception classes are in `com.anthropic.errors.*`:

| Failure | Java class |
|---|---|
| 400 | `BadRequestException` |
| 401 | `UnauthorizedException` |
| 403 | `PermissionDeniedException` |
| 404 | `NotFoundException` |
| 422 | `UnprocessableEntityException` |
| 429 | `RateLimitException` |
| >=500 | `InternalServerException` |
| Network failure | `AnthropicIoException` |

The base class is `AnthropicServiceException`, which goes at the end of a catch chain. Watch the capitalization of the network class: Java spells it `AnthropicIoException` with a lowercase `o`, whereas the C# SDK uses `AnthropicIOException`.